It is Ravi's week on bug duty. A customer issue is being discussed in a Slack thread, the CI build is red, and three containerized services are misbehaving together. He usually writes Claude Code a detailed step-by-step brief for each problem.

Much shorter prompts will do. For the Slack report, Ravi enables the Slack MCP, an MCP server that connects Claude Code to Slack. He then pastes the bug thread into Claude and just says "fix", with zero context switching. For the red build, he types the goal and does not micromanage how to reach it:

```
go fix the failing CI tests
```

For the services, he points Claude at the docker logs, an approach that the Claude Code team recommends for troubleshooting distributed systems. MCP servers are added with `claude mcp add` or the `"mcpServers"` block in `settings.json`.